Anthropic launched Claude in Microsoft Foundry on November 18, 2025, with Azure customers as its audience. Three properties defined the offering at launch. Billing ran through Azure, authentication used OAuth, and the full Messages API was accessible. That Messages API access included extended thinking, prompt caching (5-minute and 1-hour), PDF support, the Files API, Agent Skills, and tool use.